**Q: Can one group have both a daily and a monthly spending cap on the Claude apps gateway, or does the second replace the first?**

It can have both. The `period` field of a spend limit takes `daily`, `weekly`, or `monthly`, and a scope (a user, a group, or the organization) can hold one cap for each period. A group could carry a daily, a weekly, and a monthly cap at the same time.

Each cap is enforced independently, and a developer who is over any one of them is blocked. Someone who has passed the daily cap gets `429` responses even with plenty of room left in the monthly cap.